**Q: For Claude API errors in Java and C#, do I finish the catch chain with something like `APIStatusException`?**

`APIStatusException` belongs to the PHP SDK; Java and C# each have their own base class. In the Java SDK (`com.anthropic.errors.*`), catch `NotFoundException` for a 404, then `RateLimitException` for a 429, and end with `AnthropicServiceException`. In the C# SDK, catch `AnthropicNotFoundException` first, `AnthropicRateLimitException` second, and `AnthropicApiException` last.

| Step | Java | C# |
|---|---|---|
| 404 | `NotFoundException` | `AnthropicNotFoundException` |
| 429 | `RateLimitException` | `AnthropicRateLimitException` |
| Base | `AnthropicServiceException` | `AnthropicApiException` |

Both follow the Claude API SDK rule of ordering clauses from the most specific subclass to the base class.